Launch morning for a museum audio-guide writer is scripted to the minute: create the protected workspace at 9:00, open it to the first museum at 9:05. The project manager assumes the log of Anthropic staff access is complete from the first request, since the workspace is brand new.

Being on and recording are separate moments for Access Transparency, the Compliance API record of access to your data by Anthropic personnel. In the organization that carries Enterprise Frontier Safeguards (EFS) customers' traffic, recording starts up to 2 hours after Access Transparency turns on, and access during those hours might get no record. A new workspace is no exception. One created with EFS on has Access Transparency on before its first request, yet recording can still begin up to 2 hours later.

The delay applies on Claude Platform, Claude Platform on AWS, and Claude Models on Google Cloud (Anthropic managed).